**`thinking` and `redacted_thinking` blocks in tool-use responses**

`thinking` and `redacted_thinking` are content block types that code iterating over `response.content` should handle alongside `text` and `tool_use`. The reason is that the model may emit a leading thinking block in a Claude API tool-use response. A Claude Cookbook recipe (March 5, 2025), run with `claude-sonnet-5-5` and the Anthropic Python SDK, skipped them while printing. Here `response` comes from `client.messages.create`.

```python
for block in response.content:
    match block.type:
        case "text":
            print(block.text)
        case "tool_use":
            print(f"Tool: {block.name}({block.input})")
        case "thinking" | "redacted_thinking":
            pass  # the model may emit a leading thinking block; nothing to print
        case _:
            raise ValueError(f"Unexpected block type: {block.type}")
```